Once you've ruled out every cause that the Verification Portal for Claude Platform suggests, look at your cloud's own configuration. On Microsoft Azure, the Reader role may have been given to Anthropic's app in a different way, such as in the Azure portal. Remove that assignment and have an owner of the subscription run the second of the Verification Portal's two commands once more. On AWS, ask the admins if a resource control policy prevents role assumption by principals outside the AWS organization. Both checks address “Couldn’t verify access” while linking.